An organization owner had two headers saved for her agency's telemetry collector: an Authorization header with the collector's token and a second header her monitoring team asked for. She later entered a third header by itself and saved, and the first two were gone.

That follows from how **Telemetry headers** works in Claude for Government. This setting on the admin portal's **Config** page holds the headers each product sends with every telemetry request, and saving does not merge entries. The headers entered replace all of the saved ones. To add her third header, she enters all three, including the Authorization header, and then saves. Changing one header works the same way: when the token rotates, she enters the new Authorization value together with every other header that should remain.